The sidebar of a real estate listing assistant shows each conversation by name. Users want to rename conversations, and the developer also wants to retag them and adjust their spending caps. Having read that only tools and MCP servers can change after a conversation begins, she starts building a separate database for names and tags.

That limit in Claude Managed Agents is narrower than it sounds. It concerns the agent-configuration fields of a session, where `tools` and `mcp_servers` are the only ones that can change after creation. A session's `title`, `metadata`, and `budget` have their own session-update paths, distinct from the mid-session update of those two agent fields.

She can therefore treat the rename as a change to the session's `title`, the tags as `metadata`, and the cap as `budget`. None of them belongs inside the `agent` object that `sessions.update()` takes when tools or MCP servers are replaced.